`HANDLERS`, in this Python pattern for the Messages API, is a dict from tool names to the functions that do each tool's work. The handler call is wrapped in `try` and `except` so that a failure goes back to Claude as a result:

```python
try:
    result["content"] = HANDLERS[call.name](**call.input)
except Exception as exc:
    result["content"] = f"{call.name} failed: {exc}"
    result["is_error"] = True
```

`call` is a `tool_use` block from Claude's response, and `result` is the `tool_result` block being built for it. On failure, the content names the tool and the exception, and `is_error` is set to `True`.